"Submitted" has a broad meaning in the Claude for Financial Advisors Contributor License Agreement (CLA), v2.2: any form of electronic, verbal, or written communication sent to Anthropic or its representatives. This includes, but is not limited to, electronic mailing lists, source code control systems, and issue tracking systems managed by or on behalf of Anthropic for discussing and improving the Work, meaning the products Anthropic owns or manages. Communication conspicuously marked or otherwise designated in writing as "Not a Contribution" is excluded.